**Briefing: The Machine plugin in the Claude marketplace**

The Machine is a plugin listed in the Claude marketplace at claude.com/marketplace/plugins/the-machine. Its maker carries the same name as the plugin: the credit on the listing reads "Made by The Machine". The listing is also marked "Anthropic verified".

One sentence on the listing describes what the plugin does: "Connects Claude to your own Machine, with skills that say when and how to use it: your to-dos, promises, people and how you write."

That description has two parts. The first is a connection, which links Claude to a Machine that belongs to the user. The second is a set of skills that come with the plugin. According to the listing, these skills cover two questions about the user's Machine, namely when to use it and how to use it.

The listing then names four subjects, all of them personal to the user:

- the user's to-dos
- the user's promises
- the user's people
- how the user writes

The name appears in three roles, which are worth keeping apart. "The Machine" is the plugin, "The Machine" is also its maker, and "your own Machine" is the thing that the plugin connects Claude to.